**Briefing: What the Sigma Connector Exposes to Claude**

*What it is.* The Claude marketplace lists a connector for Sigma. With it, a person working in the Claude interface can query the data they have in Sigma, search through it and explore it from that same interface.

*Kinds of work it supports.* Three activities are named in the marketplace listing. A user can search across their organization for relevant data. A user can iterate on complex questions. A user can also start an agentic workflow, and the way to do that is by calling a Sigma agent.

*Tools.* The connector provides ten tools, which the listing gives by name in this order:

1. `begin_session`
2. `describe`
3. `list_documents`
4. `query`
5. `search`
6. `screenshot`
7. `list_resources`
8. `read_resource`
9. `call_agent`
10. `build_workbook`

*Reading the list.* The marketplace page names these tools without describing their parameters or behavior one by one. Some names echo the wording of the connector's description. `search` and `query` repeat two of the verbs in the tagline, "Query, search, and explore your data with Sigma," and `call_agent` echoes the phrase "calling a Sigma agent." Two of the ten names begin with `list_`, namely `list_documents` and `list_resources`. The first tool listed is `begin_session` and the last is `build_workbook`.